Role prompting defines an expert persona or perspective in how a query is phrased, as in "You are a financial advisor." Anthropic's article "Best practices for prompt engineering for 2026" (November 10, 2025) says it can be effective, but that heavy-handed role prompting is often unnecessary with modern models. The article also warns against over-constraining the role, because overly specific roles can limit the AI's helpfulness. "You are a helpful assistant" is often better, it says, than "You are a world-renowned expert who only speaks in technical jargon and never makes mistakes."